**Q: A colleague told me that updating a Project Artifact status page is just a matter of saying a short phrase. True?**

Your colleague is correct. After the Project Artifact plugin has published a status page to claude.ai, you update it by saying "refresh the artifact". The plugin then redeploys the page to the same URL and gives you a delta summary, meaning an account of what changed since the last render.

The refresh re-gathers the project's live state, and it is backed by a per-project config stored on your machine. Teammates keep using the link they already have.